**Suppose one of my agents on Claude Managed Agents saves something wrong to memory. Can I find out where it came from and undo it?**

You can do both. All changes to memory in Claude Managed Agents are tracked with a detailed audit log, and that log lets you tell which agent and which session a given memory came from. Once you have found the bad entry, there are two ways to deal with it: you can roll back to an earlier version, or you can redact content from history. Anthropic lists audit logs among the enterprise features of the built-in memory layer, together with scoped permissions and full programmatic control. The feature launched in public beta.